Token-preview streaming for Claude Managed Agents, which sends an agent's reply in fragments as it is written, was gated per organization while the 2026-07-01 update rolled out, according to the `skill.md` of the Chat SDK × Managed Agents quickstart. In an organization without the gate, everything works and nothing streams. The `event_deltas` query param is silently ignored, an `event_start` event never arrives, and each reply is posted whole. The quickstart's verdict on this symptom: "That is the org, not your code."